**Making `httpx` tracing tools see Claude calls**

Customers of a florist's order assistant complain about slow replies, so the developer opens the dashboard fed by OpenTelemetry's `HTTPXClientInstrumentor`. Calls to the delivery service are listed, but the instrumentor has recorded none to Claude.

That instrumentor patches the `httpx` package, and so does Sentry's `httpx` integration. The Anthropic Python SDK sends requests with `httpx2`, an API-compatible fork in a separate package, so such tools miss them by default.

To use these tools with the SDK, place this at the very top of the program's entry point:

```python
import httpx2

httpx2.alias_httpx()
```

Order matters: the call runs once at startup, before anything imports `httpx`. Its reach is also wider than the Claude client. For the whole process, `import httpx` now resolves to `httpx2`, so the florist's delivery-service code that imports `httpx` gets `httpx2` as well.